Before running a report on his Claude Code sessions, a consultant with several tools connected wants to know exactly what the model will see. With the Receipts plugin, the only thing that reaches the model is a small summary made of three items: his name from `git config`, aggregate counts, and project names. No code is sent and no conversation content is sent. Tool names and MCP server names are left out too, which means the list of services he has connected never leaves his machine. The reading itself is done locally from his session history. Since project names are part of the summary and appear in the report, he can narrow the run with `/receipts for <project>`.